**Two ordering checks before sending new messages to a thread**

When assembling the `messages` array for a follow-up turn on a Claude Messages API message thread (beta, `message-threads-2026-08-12`), look at order on two levels if an async tool call has just completed. Across messages, the call's outcome cannot sit in the second or a later message. Within the opening message, no text may come before it. Suppose a report-generation call finishes and you also want to add a note for Claude: outcome first, note after. This is the placement rule for a late result in a continue request.